Which language should the worker process be written in? A museum's digital team asks this while planning a cataloguing agent on Managed Agents. The agent needs the museum's own functions, such as fetching an accession record, and the team wants ready-made code that executes them on request. Their existing services are in Java and Go.

Go is the match. The helper is the session tool runner, which runs a developer's tools for a session's custom tool calls while the session drives the agent loop. Three Claude SDKs provide it: Python, TypeScript and Go.

The Java SDK has a tool runner for the Messages API, as do the C#, PHP and Ruby SDKs, but those four are not among the SDKs with the session variant. The feature is in beta on all models, with Managed Agents support on the Claude API and Claude Platform on AWS.